# How to launch the MCP Inspector and run a first tool test (Python MCP SDK)

These steps open the MCP Inspector, the browser-based tester included in the Python MCP SDK, against a Model Context Protocol (MCP) server stored in `mcp_server.py`.

1. **Check Node.js.** The `mcp dev` command now starts version 2 of the Inspector, and version 2 needs Node.js 22.19 or later.

2. **Activate the project's Python environment.** The exact command depends on the project, so look it up in the project's README.

3. **Start the Inspector**, substituting your own file name if it differs:

   ```bash
   mcp dev mcp_server.py
   ```

4. **Open the local URL from the terminal.** The command starts a development server and prints an address for the browser. In one sample run with Inspector version 1, the output reported a proxy server listening on port 6277 and the Inspector itself running at `http://127.0.0.1:6274`.

5. **Start the MCP server from the interface.** In version 2, turn on the switch on your server's card. Version 1 had a "Connect" button for this purpose.

6. **Select a tool** from the list in the Tools tab, for example `read_doc_contents`.

7. **Fill in its inputs.** For `read_doc_contents`, enter a document ID such as `deposition.md` in the `doc_id` field.

8. **Run the tool** with "Execute Tool" (the label was "Run Tool" in version 1).

9. **Read the result.** Look for two things: that the call succeeded, and that the output is the content you expected for that document.